**We trim `tools` on each request to whatever seems relevant for that turn. Will that clash with async calls?**

Yes. On the Claude API, a call can be async only when its tool is a custom tool that the request defines. If your trimming removes `run_tests` from `tools`, a call to `run_tests` can't be async, because the request no longer defines that tool.

After you've answered a call with `status: "running"`, keep the tool's definition in every later request of the conversation. This holds even after the call has ended, and dropping the definition makes the request return a 400 error. Exempt those tools from your trimming. If your aim is to stop Claude from calling the tool again, use mid-conversation tool changes instead.